"Link your Claude organization" is the label that belongs on the button for Linked billing in Claude Platform OAuth, a Beta Service, and Anthropic lists no alternative for it. The similar phrases "Link your Claude account" and "Link your Claude identity" are easy to confuse with it. Those two are among the six options for the Claude sign-in button, not for the Linked billing button.